A platform engineer has found a recent change that lines up with a CI problem, and he needs to know what it probably means and what to suggest to the team.

Two rows in the fictional example correlation table of the On-Call Kit's test-failures reference, published by Anthropic, pair a symptom with a change.

In the first, the executed-test count dropped and a skip/filter config or flag changed in the window. That usually means the filter is over-matching and tests are being silently skipped. The step is to propose reverting the filter change and verify that the executed count recovers.

In the second, failures hit all pipelines simultaneously and a runner-image or shared-dependency update landed in the window. That usually means an environment regression, not a test regression. The step is to propose pinning the previous image.

Both steps are proposals; in the kit, a human decides what to do.